The terms for Claude Platform OAuth come from two places: your agreement with Anthropic, such as the Commercial Terms of Service, and the Service Specific Terms. Under them the feature is provided as a Beta Service, meaning prerelease software. While the beta lasts, its endpoints, parameters and behavior are all subject to change, and the feature might not be suitable for production use.